**The `group` field in a tag-grouped cost response**

`group` is the part of each row that says which tag value the row describes. In a Usage and Cost Analytics API report grouped by `tags.claude_apps[cost_code]` (beta, for eligible Claude Enterprise organizations), it looks like this:

```json
{ "tags": { "claude_apps": { "cost_code": "CC-4410" } } }
```

Every tag value with usage or cost gets its own row, and one more row collects usage that has no value. The amounts on these rows are expressed in cents.